Choosing between an `"image"` and a `"document"` block for a Claude Messages API request depends on what kind of file an ID points to. A file ID from the Claude Files API can be turned into a name and a MIME type with one lookup, without listing every file. In the Python SDK (0.124.0 or later), that lookup is `client.files.retrieve_metadata`, and the values arrive as `filename` and `mime_type`.

```python
import anthropic

client = anthropic.Anthropic()

info = client.files.retrieve_metadata("file_011CNha8iCJcU1wXNR6q4V8w")
if info.mime_type == "image/png":
    print(f"{info.filename} goes in an image block")
```